The `morning-plant-pulse` skill is part of the Claude for Manufacturing plugin, kept in the GitHub repository `anthropics/claude-plugins-official`. It runs an overnight sequence that the plugin calls Chain 3: `data-consolidate` → `daily-production-report` → publish. The page is rebuilt overnight so that the morning production report already exists when the morning meeting begins. By the skill's own account, a supervisor would otherwise spend sixty to ninety minutes putting that report together by hand from the same four or five exports.